# Decision guide: tracking video order in a Zoom Meeting SDK app

A Zoom Meeting SDK app can query video order on demand through `IMeetingVideoController` or be told about changes through the `IMeetingVideoCtrlEvent` interface. The choices below draw on the Zoom plugin's Windows guide in anthropics/knowledge-work-plugins.

**If the app needs the order right now,** call `GetVideoOrderList()` on the controller. Its return type is `IList<unsigned int>*`, and each item is a user ID. The plugin's example guards against a null list, then loops using `GetCount()` and `GetItem(i)`.

**If participants should see the host's arrangement,** use `EnableFollowHostVideoOrder()`. The example passes `true`, and does so only after `IsSupportFollowHostVideoOrder()` confirms that the feature is supported.

**If the app needs to know whether following is active,** there are two routes. `IsFollowHostVideoOrderOn()` gives the current state on request. `onFollowHostVideoOrderChanged(bool bFollow)` announces a change in the setting, where true means the host's order is now followed and false means the local order is used.

**If video tiles must react to the host,** implement `onHostVideoOrderUpdated`, which fires when the host changes the order and carries the list of user IDs:

```cpp
void onHostVideoOrderUpdated(IList<unsigned int>* orderList) override {
    if (orderList) {
        for (int i = 0; i < orderList->GetCount(); i++) {
            unsigned int userId = orderList->GetItem(i);
            // Reorder video tiles accordingly
        }
    }
}
```

**If the user's own arrangement matters,** implement `onLocalVideoOrderUpdated(IList<unsigned int>* localOrderList)`, the callback for changes to the personal order.